**Our org policy admin wants Anthropic's "Cloud Identity customer ID" to unblock my KMS grant. What's that about, and where do I get it?**

Your Google Cloud organization is probably enforcing domain restricted sharing, the constraint `constraints/iam.allowedPolicyMemberDomains`. When enforced, it blocks the grant that gives Anthropic's service account access to your Google Cloud KMS key for Claude customer-managed encryption keys (CMEK).

Allowing Anthropic's Cloud Identity customer ID is one of two ways to lift the block, and you get the ID by contacting Anthropic. The other way is a project-level exception to the constraint. Either one removes the block, after which you can make the grant on the key.